**Q: I heard that with `ant apply` around, creating Claude Managed Agents agents from the SDK is simply wrong now. Should I rip out every `agents.create()` call?**

Not necessarily. The SDK's `agents.create()` is the in-code equivalent of defining an agent as a file and syncing it with `ant apply`, the `ant` CLI command. What decides between them is how the agent gets provisioned and maintained. When your software has to provision agents programmatically, `agents.create()` is the fitting tool. For an agent that a human maintains, such as one whose system prompt your team edits, prefer a version-controlled file plus `ant apply`. Any `agents.create()` call you keep should be one-time setup with the agent ID persisted, not something that runs on every request or cron tick.